When a streamed Claude API response begins normally in a Go program, goes quiet, and then fails 5 minutes later, the cause is the default idle limit of the Anthropic Go SDK. The limit concerns time without data on a stream that's underway, not the stream's total length. Changing it takes `option.WithStreamIdleTimeout()`, which is accepted at client level or on a single request. Writing `option.WithStreamIdleTimeout(0)` removes the limit altogether.